Send it back, but don't run it. That instruction fits one kind of block in a Claude API conversation where a refused turn moved to another model: a complete tool call that never received a result and that precedes the `fallback` block in its `assistant` message. Both the missing result and the position are required for the rule to apply. The API passes over the call, which makes it a skipped call under Resumable Messages, the beta feature with header `resumption-2026-10-08`.